**The version check on Windows shows an older client**

Marco, a bioinformatics researcher, sees `<host> needs a jump host, which Claude can’t use here` in Claude Desktop on Windows. He runs `ssh -V` in PowerShell, and the version it prints is below 9.4.

Desktop needs `OpenSSH_for_Windows_` 9.4 or later to connect through Microsoft's OpenSSH client instead of its built-in one. When the output shows anything else, Marco has two routes:

* Add the **OpenSSH Client** optional feature in Windows and install pending Windows updates.
* Install [Microsoft's newer OpenSSH build](https://learn.microsoft.com/en-us/troubleshoot/windows-server/system-management-components/upgrade-in-box-openssh-to-latest-openssh-release).

Either way, he then quits Claude Desktop and reopens it.

The same jump host, Kerberos, or host key message may still return. Marco's laptop is managed by his institute's IT staff, so in that case he sends them Claude Desktop's logs.